**Signing out of sites saved in Claude's browser**

Ending the saved logins in Claude Desktop's built-in browser has two consequences: your sites will need a fresh sign-in, and Claude Code's browser might lose its sign-ins as well. The command that does it sits in the **⋮** menu of the browser panel and is named **Clear browsing data**.